**Is there a Haiku or a 4-series model that supports refused-turn takeover?**

One Haiku model, `claude-haiku-5-5`, and one 4-series model, `claude-opus-4-8`, are on the list of models for handing a refused turn to another model. The other Opus entries are `claude-opus-5`, `claude-opus-5-5` and `claude-opus-5-6`. Sonnet has `claude-sonnet-5`, `claude-sonnet-5-5` and `claude-sonnet-5-6`. Mythos has `claude-mythos-5`, `claude-mythos-5-1` and `claude-mythos-5-2`, and Fable has `claude-fable-5`, `claude-fable-5-1` and `claude-fable-5-2`. Together these are the supported models for refusal handling in Resumable Messages, a beta feature of the Claude API.